Hiroshi, who maintains a small newsroom's servers, ran `ssh` in a terminal because Claude Desktop couldn't reach a machine. Now he has a screen of output and isn't sure what it tells him.

When you test a failing Claude Desktop SSH connection in a terminal, there are four outcomes, each with its own next step:

- **`ssh` connects**: check whether you use one of the SSH setups that work in a terminal but not in Claude Desktop.
- **`ssh` asks or warns about the host key**, the key the machine presents: check that key before you answer.
- **`ssh` isn't found in PowerShell** on Windows: install Microsoft's OpenSSH client.
- **`ssh` fails too**: send the output to the remote machine's administrator or your network administrator.

Hiroshi's command failed the same way Desktop did, so he forwards the output to the newsroom's network administrator.